**Check before retrying an MCP call that lost its connection**

A missing answer from an MCP tool in Claude Code does not show that the call never ran. When the connection closes or hits a TLS error ahead of the tool's reply, first find out whether the call went through, and only then decide on a retry. A closed connection appears as `closed (ECONNRESET) before tool "<tool>" answered`, while the TLS failure appears as `failed with a TLS error (EPROTO) before tool "<tool>" answered`.